Luis's trace collector at a bike rental company turns away any request without a token. He wants Claude spans delivered to it, and months later he also expects to look up which token he used by reading the configuration back.

The first part is what the `headers` parameter does. On a Claude API telemetry destination, created with the beta endpoint `POST /v1/organizations/telemetry_destinations`, `headers` is a map of request headers that the API sends with every delivery, typically the collector's authentication header:

```json
{
  "endpoint_url": "https://gateway.example.com",
  "workspaces": {"type": "all"},
  "headers": {"authorization": "<collector token>"}
}
```

The second part won't work. Header values are write-only, and the API never returns them. A read shows only `header_names`, which here lists `authorization`. Luis has to keep his own record of the token.